Before trusting scores for her Claude language-tutoring chatbot, a developer keeps a handwritten list of file hashes so that she can tell whether the test code changed between runs. She would like the tooling to do this for her.

The eval runner template in the claude-api skill, `runner-scaffold.mjs`, has a harness-integrity gate that detects changes to the files it digests. When the user runs the scaffold with `--approve-harness`, it records a sha of three things:

1. the runner file
2. any lockfile beside the runner or in the directory it is run from
3. `_state.json.harness_paths`

The first run exits with code 2 until this approval has happened once. She passes the flag herself, since it is reserved for the user and a coding agent should not supply it.